**Saving the finished reply after streaming Claude in Python**

*My chat app streams with `client.messages.create(stream=True)`, and I've been gluing pieces together by hand so I can store the whole reply afterwards. Surely the SDK can do this?*

It can, through a different method. In the Anthropic Python SDK, `messages.create(stream=True)` is only a raw event iterator, and it performs no final-message accumulation. The helper `client.messages.stream()` accumulates state for you and exposes both `text_stream`, for the text as it arrives, and `get_final_message()`, for the assembled message:

```python
with client.messages.stream(
    model="claude-opus-5-6",
    max_tokens=64000,
    messages=[{"role": "user", "content": "Suggest a weekend project"}]
) as stream:
    for text in stream.text_stream:
        print(text, end="", flush=True)
    message = stream.get_final_message()
```

The trade-off is memory: the raw `stream=True` form uses less. For an app that stores the complete reply, use the helper, which is the recommended option.